**Are spaces, dots or version numbers OK in an Agent Skill's name?**

*I want to call mine "PDF Forms v2.1" so people can tell revisions apart.*

The digits are fine, but the rest of that string breaks the rules. `name` is a required field in the YAML frontmatter at the top of a Skill's `SKILL.md` file, and it accepts only lowercase letters, numbers and hyphens. Capitals, spaces and the dot all have to go, which leaves something like this:

```yaml
name: pdf-forms-v2-1
```

Three more limits apply. The value can be at most 64 characters long, it cannot contain XML tags, and it cannot contain the reserved words `anthropic` or `claude`. A name such as `claude-pdf-forms` uses only permitted characters and is still disallowed because of the reserved word.